Tunde's startup rents out ready-made cloud sandboxes to programmers. He wants every new sandbox to boot with Anthropic's coding agent already installed, and he is thinking of patching the program a little and folding the model usage into his monthly fee.

Preinstalling or running Claude Code inside a company's own products or services, such as hosted sandboxes or other agent infrastructure, is possible, but with requirements. Unless Anthropic and the company have mutually agreed otherwise, Tunde must accept Anthropic's Commercial Terms of Service and satisfy two conditions. First, the Claude Code binary has to stay unmodified. Second, his company may not pay for, resell, or intermediate Claude usage on behalf of its end users.

Both of his extra ideas break a condition: the patch modifies the binary, and the bundled fee pays for his customers' usage. He can ship the sandboxes with Claude Code as published and leave both ideas out.